# Analysis Window Versus Rule Date Range in `tres-rollup-rules`

Two kinds of dates come up in Step 0, the scope step, of the `tres-rollup-rules` skill from the TRES Finance plugin for Claude Code. The skill proposes rollup rules, which merge repetitive sub-transactions into one entry per interval, and it treats the two kinds of dates separately.

| | Analysis window | Rule date range |
|---|---|---|
| What it affects | The discovery queries only | The rule that gets created |
| Purpose | Looking at recent, representative activity | Bounding the rule in time |
| When nothing is given | All history is analyzed | The rule runs from the beginning of time, indefinitely |
| When it is set | When the user names a period | Only when the user explicitly wants the rule bounded |

An analysis window is optional. If a user says "Q1 2025", the discovery queries run from `2025-01-01T00:00:00Z` to `2025-03-31T23:59:59Z`. Those timestamps do not become the dates of the rule.

For the rule itself, the skill prefers no `startDate` and no `endDate`. An open-ended rule keeps catching matching transactions going forward. A rule discovered from first-quarter activity would thus still be created without dates unless the user asked for a bounded one.

The other scope settings have broad defaults too. All wallets and all non-spam asset classes are included unless the user narrows either one, and clustering hints such as "focus on gas fees" are accepted but optional. The skill tells Claude to confirm the scope briefly and then start, and its sample confirmation includes the sentence "Rules I propose will be open-ended unless you want them date-bounded."